**Worked example: matching the Jobber plugin's suggested uses to its tool names**

Suppose a business owner who keeps records in Jobber reads the Jobber plugin's listing in the Claude marketplace and wants to know which record types bear on a day's questions. The listing suggests four uses: seeing what needs attention, checking who owes money, planning upcoming work, and turning a customer email into a ready-to-review quote. It does not assign particular tools to these uses, so the pairings below go by name alone.

*Who owes money?* The tool names that mention invoices are search_invoices and get_invoice, and those that mention clients include search_clients and get_client.

*What work is coming up?* Jobs appear in search_jobs and get_job, and visits appear in search_visits and get_visit.

*A customer has emailed about a price.* Quotes appear in search_quotes and get_quote.

Those pairings use five of the seven search tools and five of the seven get tools. The remaining two search tools are search_properties and search_requests, and the remaining two get tools are get_property and get_request.

The owner may then want to act as well as ask. According to the listing, the plugin lets users get answers and take action across clients, quotes, jobs, invoices, payments, and the schedule, and the user reviews and approves changes before they are made.